**`details.content`: four kinds of edits**

`details.content` is the part of a Safety Cases API (beta) message read that carries the stored request and response of a flagged message. A flagged message is one that Anthropic lists in a Safety Case for your team to investigate. Anthropic alters the content in four ways, so it isn't an exact copy:

- Some URLs are cut to their host.
- MCP server tokens are redacted.
- Thinking blocks are removed.
- An image or a document can be replaced with resized images or a placeholder.